An agent that triages bug reports for a mobile studio runs long loops on the Claude API. The developer has one afternoon to reduce its cost and a list of candidates: shorter outputs, batching, lower effort, a different model. He wants to know where to start.

Prompt caching comes first. It reprices input that is already cached, such as the system prompt, tool definitions and earlier turns, to the model's cache-read rate, a small fraction of base input. Output quality does not drop. In Anthropic's published runs it was the largest single lever on every model and benchmark measured, cutting agent-loop cost several-fold at high hit rates. Those results are directional, so he measures his own workload.

Caching is also permanent. He keeps it on while he works through the other free wins and, later, tradeoffs such as effort and model choice.